**Learning Claude with a Free account and no background**

A person who has never used an AI assistant and holds only a Free Claude account can still take Claude Academy's introductory course. Accounts on Pro, Max, Ultra, Team, and Enterprise meet the requirement as well. What the Free user cannot do is try every covered feature first-hand, because a few of them, such as Cowork and Research, call for a paid plan. The lessons flag those cases as they come up. The course with these entry conditions is Claude 101.